After an MCP server asks the client to sample an LLM with `sampling/createMessage`, the client's answer must say which model generated the message, what role the message has and what it contains. It can also report why sampling stopped and attach metadata. The Model Context Protocol schema, version 2026-07-28, calls this answer `CreateMessageResult`. Its mandatory members are `model` (string), `role` (`Role`) and `content`, while `stopReason` (string) and `_meta` (`MetaObject`) can be left out. That same protocol version deprecates the type under SEP-2577.